Reorganizing a front-end project means dozens of small steps: create a folder, move a component, copy a template, fix an import. Hana is doing this with Claude Code and is tired of confirming routine file operations, yet she still wants a say before other commands run in her shell.

She should press Shift+Tab until the permission mode is acceptEdits. A permission mode sets how much Claude may do without asking, and acceptEdits lets file edits and common filesystem Bash commands such as `mkdir`, `mv` and `cp` go through with no prompt. The mode is not a blanket approval. Claude still checks with Hana before it runs other shell commands, so the folder shuffling flows while anything outside that category waits for her answer. Pressing Shift+Tab again moves her on to another mode when the cleanup is finished.